A developer who prefers working with Claude Code purely in the terminal removes the VS Code extension, only to find it back a few days later. He uninstalls it again, and it returns once more.

The Claude Code CLI is doing the reinstalling. Running `/ide` from an external terminal while VS Code is running makes the CLI reinstall the extension. Before v2.1.318, starting `claude` in VS Code's integrated terminal also reinstalled it.

To stop this, he sets the `autoInstallIdeExtension` key to `false` in `~/.claude.json`:

```json
"autoInstallIdeExtension": false
```

The file is `~/.claude.json` in the home directory. With that key in place, he uninstalls the Claude Code VS Code extension again, and the CLI stops reinstalling it.